An exam-prep site for beekeepers has the model answer its own A, B or C questions to catch faulty answer keys. The old request closed with `{"role": "assistant", "content": "The answer is ("}`, a prefill that Claude continued with the letter. After a switch to Claude Opus 5.6 (`claude-opus-5-6`), the Claude API returns a 400 error, because only Claude 4.5 and earlier models accept a prefill.

The replacement uses the system prompt. The developer deletes the `assistant` message, leaving the `user` question last in `messages`, and asks in the `system` field for only the answer's letter. `max_tokens` is set high enough for the whole response, thinking tokens included.

The letter is read from the response's `text` block, which can follow a `thinking` block, and is not joined to `The answer is (`. Since an instruction doesn't guarantee how the response starts, the code checks the text.